**Q: I've told Claude plenty about my company in past chats, so the corporate-legal setup will just pull that in and save me some typing, right?**

It is instructed not to. The cold-start-interview skill in Anthropic's corporate-legal plugin tells Claude to build a fresh professional profile from two inputs only: what you type and the documents you explicitly share. Your personal Claude history, unrelated conversations, prior sessions, user memory and your home-directory CLAUDE.md are all excluded. If something relevant comes up in the current conversation, for example you mentioned the company earlier, Claude is to ask before using it. Nothing personal goes into the corporate practice profile unless you type it or approve it.